A developer adapting a reporting skill for a design studio sees the number 3 come back from Zoho Books for the month the fiscal year starts, and nearly reads it as March. The currency and locale rule in Anthropic's Small Business plugin describes the values that Zoho Books `get_organization` returns: `country_code`, `currency_code` and `fiscal_year_start_month`.

According to the rule, `fiscal_year_start_month` is a zero-based month index, meaning counting starts at zero, and `0` is January. The financial year end is the last day of the month before that index. On that counting, `3` is April, so the studio's year ends on 31 March. A value of `0` gives a year end of 31 December. The plugin resolves periods such as "year to date" against the financial year end, so reading the index one month off would shift those periods.